A product manager at a travel startup asks Tomás, the team's infrastructure engineer, where their trip-planning agent is allowed to pick up the links that it opens. The planner is a Managed Agents agent on Amazon Bedrock, and Tomás reads its configuration with the `anthropic_beta_bedrock_agent` data source in the Anthropic Terraform provider (public beta).

His answer sits in the read-only block `tools.agent_toolset_20260401.configs.web_fetch.url_sources`, which describes the sources that contribute URLs the web_fetch tool may fetch. Three nested attributes divide the question by origin:

- `client_tool_results` covers the results of custom tools.
- `server_tool_results` covers the results of the web_search and web_fetch tools.
- `user_input` covers URLs in the text of user messages.

Tomás checks each of the three in turn. If `url_sources` itself is null, it was not set, and every source is allowed.